In a headless environment, signing in to an MCP (Model Context Protocol) server with OAuth stopped triggering a browser popup in Claude Code 2.1.191 (June 24, 2026); the paste-the-URL prompt appeared directly. Transient network errors got better handling in that release too. OAuth discovery and token requests were given a single retry, and retries with short backoff were added to capability discovery, meaning `tools/list`, `prompts/list` and `resources/list`.